A developer at a travel startup wants an assistant that researches and assembles itineraries. Her whiteboard shows a tangle of boxes for the assistant's definition, the place where it runs, each individual job and the logins it needs. She can't tell which box to build first.

Claude Managed Agents on Claude Platform gives that sketch a vocabulary. Its architecture has four core pieces that fit together: agents, environments, sessions and vaults, with vaults being the piece that holds credentials.

For a first working version, the minimal end-to-end code path has a fixed order: agent -> environment -> session -> stream. She starts with the agent, moves on to the environment, then the session, and finishes with the stream. Vaults are absent from that shortest path. The quickstart at `https://platform.claude.com/docs/en/managed-agents/quickstart.md` walks through the code, and `https://platform.claude.com/docs/en/managed-agents/overview.md` explains how the four pieces relate.